Claude's citations feature attaches the exact supporting passages from a supplied document to the claims in a response, and it is eligible for zero data retention (ZDR). A workload operating under ZDR can therefore turn citations on in its Messages API requests to `/v1/messages`. The eligibility carries one qualifier: restrictions apply to Covered Models. Citations run on every Claude model, but that broad model support does not remove the ZDR restriction for models in the Covered Models group.